`docx`, `pdf`, `pptx`, and `xlsx` are the prebuilt skills of Claude Managed Agents, and naming any one of them gets an agent refused by a self-hosted server. To use one there, take the skill's source from https://github.com/anthropics/skills and upload it to your server as a custom skill. The agent then uses that custom skill in place of the prebuilt one.